A company that hires another firm to run its penetration tests may wonder which of the two should seek approval to use Claude for that offensive work. The answer is the firm doing the testing. An organization that depends on outside testers leaves the application to them. This is Anthropic's guidance for Red Team Access, the tier of the Cyber Verification Program (CVP) that covers authorized penetration testing and red teaming.